Finding a discussion, reading a channel or searching messages is handled in Anthropic's law school clinic plugin by a Slack connector. Searching for, reading and fetching documents is handled by a Google Drive connector. Both come with the plugin as its general connectors and are shipped in its `.mcp.json` file. The plugin is Claude for Law School Clinics, found in the `legal-clinic` folder of the claude-for-legal repository on GitHub.